**Requiring a prompt for each Microsoft 365 write call**

An administrator may want Claude Desktop to confirm with the user each time Claude uses a particular write tool of the local Microsoft 365 connector, whatever mode the task or Code session is in. Version 20.12914.0 and later let users give approvals that outlast one call, so the change belongs in place before devices update. The setting is the value `"ask"`, placed under the tool's name in the connector entry's `toolPolicy`:

```json
{
  "toolPolicy": {
    "outlook_create_filter": "ask",
    "sharepoint_create_sharing_link": "ask"
  }
}
```